**Q: Reading an older module: in version 0.2.0 of the Anthropic Terraform provider, `last_error` directly under `delivery_health` was deprecated but still populated, right?**

Right. Version 0.2.0 (2026-12-15) added a read-only `delivery_health.traces` to `anthropic_beta_telemetry_destination` and its two data sources, holding `last_error`, `last_error_at` and `last_success_at`. The three attributes of the same names directly under `delivery_health` were deprecated in that version, though they still held their values. That overlap was brief: version 0.3.0 (2026-12-16) removed deprecated fields from beta telemetry destinations as a breaking change, so expressions should read all three values under `delivery_health.traces`.